A single medication dosing block, meaning `<medical_guidance>` system prompt text about children's over-the-counter doses, serves nine models word for word:

- Claude Fable 5.1 and Claude Fable 5
- Claude Opus 5.5, Claude Opus 5, Claude Opus 4.8, Claude Opus 4.7 and Claude Opus 4.6
- Claude Sonnet 5.5 and Claude Sonnet 5

It does not extend to Claude Sonnet 5.6, Claude Haiku 5.5, Claude Sonnet 4.6 or Claude Haiku 4.5. Each of those has its own block, which replaces the shared one when an application changes to that model.